**An urgent message that used to discard a web lookup**

Ibrahim built a travel research assistant on Claude Code SDK sessions. Users often add a correction while Claude is still loading a web page, and his app sends those corrections with priority "now". Each one used to cancel the running lookup, so he wrote code that held urgent messages back until the page had loaded.

Claude Code 2.1.287 (October 1, 2026) made that code unnecessary for web lookups. The release improved SDK sessions so that a message sent with priority "now" no longer cancels a running web fetch or web search. The fetch or search keeps loading in the background instead.

After updating, Ibrahim removes his holding logic and sends corrections with priority "now" as they arrive. The improvement named two tools specifically: web fetch and web search.